Before estimating unpaid overtime for delivery drivers, a paralegal at a courier company has to decide how many years of timesheets to pull.

The wage-hour-qa skill, part of the employment-legal plugin in Anthropic's claude-for-legal repository, gives the FLSA statute of limitations under 29 U.S.C. §255(a) as 2 years, or 3 years for willful violations. That period is the lookback, the span of past work the calculation covers.

The skill tells Claude to state the lookback explicitly and to compute both bookends, meaning the 2-year figure and the 3-year figure, unless the user has already established the willfulness posture. If nobody has settled whether the violation was willful, both figures are needed, so the paralegal pulls three years of records. The skill also notes that many states have a longer lookback than federal law.